# Label Reference: What the Buttons Mean During Enterprise Frontier Safeguards Setup

On Claude Platform, setup for Enterprise Frontier Safeguards (EFS, in beta) spans two sites: the Verification Portal at portal.anthropic.com, where Anthropic takes applications to programs, and the Claude Console. These are the labels that an approved company meets.

**Approved** (portal). Your company is eligible. EFS remains off until the terms are accepted and a workspace is set up.

**Finish setup** (portal). This is one form of the setup button, found by opening **Enterprise Frontier Safeguards** under **Programs**. Clicking it starts the prompts. Some of the choices that follow, such as linking an organization, are ones you can't undo yourself.

**Internal use** and **Customer use** (portal). These mark how an organization is used. You can't reverse **Customer use** on your own.

**Finish without terms** (portal). Click it at the EFS terms when you want only the data retention exemption. The exemption lets an organization that already has Legacy zero data retention use supported Covered Models, the models that require data retention, under that arrangement. It goes to the eligible organizations that you marked **Internal use**, and those with HIPAA readiness turned on aren't covered.

**Cancel** (portal). Use it for the same purpose if **Finish without terms** isn't shown. With either button, the marked use is kept, no new organization is created, and accepting the terms later remains possible.

**Configure** (Console). Look for it on the **Programs** page at platform.claude.com/settings/programs after accepting the terms. Its appearance means you have access. If it's missing, check the cases listed under Accept the terms in the EFS setup guide.